**Silencing alerts on a phone left in a rental van**

A touring theatre company's stage manager left her phone in a returned van, and Claude alerts may still show on its lock screen. The company's developer looks for a way to stop them remotely.

Signing her out through the Claude Enterprise Admin API handles it. The beta endpoint `POST /v1/organizations/users/{user_id}/sign_out`, called with a `write:members` key and the header `anthropic-beta: admin-user-sign-out-2026-10-08`, removes the push-notification registrations that Claude holds for her phones, desktop apps, and browsers. Claude then stops notifying them.

Two details affect what he tells her. The registrations belong to her account, not the company's organization, so the removal also covers her other organizations and any individual plan. It also runs asynchronously, normally done within a minute and rarely longer, and the 200 response doesn't confirm that it has finished.